The binder-gauntlet skill in Anthropic's anthropics/life-sciences repository, which validates de novo designed protein binders, lists its triggers in its description. Four quoted phrases appear there: "validate these binder designs", "run the gauntlet on these", "check developability" and "sequence liabilities". The description also says to use the skill when a user asks which designs should go to the lab, or asks for controls, a specificity panel or a validation dossier for designed binders.